No MCP (Model Context Protocol) server has to be running before you start the Python tutorial client, and the server need not be written in Python. The client starts the server itself, as a subprocess, from whatever command and arguments you hand it, provided that the command starts a stdio server. A `uv` command for a Python server and a `node` command for a Node.js server both qualify. As soon as the connection opens, the available tools get listed. The class that handles this connection is `MCPClient`.